An organization that already works with Amazon, Google or Microsoft has a listed route to Claude Opus 5.5. Amazon customers have three: Amazon Bedrock, Amazon Bedrock (bedrock-runtime) and Claude Platform on AWS. Google customers have two versions of Claude Models on Google Cloud, one Google managed and one Anthropic managed. Microsoft customers have Microsoft Foundry. Adding the Claude API itself brings the total to seven platforms for Claude Opus 5.5, a legacy model that remains available.